Two small programs at a hiking-trail guide company need to ask Claude for trail descriptions: a web service built on Anthropic's client SDK and a tiny maintenance tool that assembles raw HTTP requests. The developer holds one secret for both and wonders where it goes in each.

The secret is a bearer token, which AWS calls an Amazon Bedrock API key. It authenticates calls to Claude in Amazon Bedrock on the `bedrock-mantle` endpoint without request signing. The SDK-based service picks it up from an environment variable:

```bash
export AWS_BEARER_TOKEN_BEDROCK="<token>"
```

The HTTP tool sends it in a header instead of signing each request, using either form:

```
x-api-key: <token>
Authorization: Bearer <token>
```

One of those two headers is enough. AWS recommends signing with temporary AWS credentials whenever possible, so tokens are meant for software that can't sign.